**Teams read tools and their scopes**

`chat_message_search`, in the local Microsoft 365 connector for Claude Desktop, searches Teams messages in 1:1 chats, group chats, and channels, and it needs the Microsoft Graph scope `ChannelMessage.Read.All` as well as `Chat.Read`. `teams_list_chats` lists the user's chats and their members, to find a chat to read or post in. `teams_list_teams` and `teams_list_channels` list the user's teams and a team's channels, and need `Team.ReadBasic.All` and `Channel.ReadBasic.All`. `teams_list_channel_messages` lists a channel's messages or the replies in one conversation, and needs `ChannelMessage.Read.All`.